`GOPROXY` is the environment variable to set when Go fails to download large modules in a Claude Tag channel whose Google Cloud connection, part of federated agent access, covers `storage.googleapis.com`. The failure can occur because Go's default module proxy redirects to a signed URL on that host (current behavior, may change). Set `GOPROXY` to your own module mirror in the channel's environment variables, and allow the mirror's host. Use a mirror that doesn't redirect to Cloud Storage.